The Voice > Language option in Claude sets the language that Claude speaks and listens to in voice mode. It is located under Settings > General. A user opens that page, finds Voice > Language, and chooses a language. This option is independent of the display language, which is selected in the "Language" section under the profile icon.